PDF support is the Claude Platform feature that lets Claude answer questions about the text, pictures, charts and tables in a PDF. Every Claude model offers it. The feature is always on in the Messages API and likewise always on in Managed Agents, so neither API needs it switched on before a PDF is used.